**Managing skills from Rust**

A new skill is made with `POST /v1/skills` and an existing one is fetched with `GET /v1/skills/{skill_id}`, and in both cases Rust code receives a `Skill`. Enumerating skills through `GET /v1/skills` produces a `Page<Skill>`, and removing one through `DELETE /v1/skills/{skill_id}` produces a `DeletedSkill`. In the Anthropic Rust SDK these are `create(SkillCreateParams)`, `retrieve(SkillRetrieveParams)`, `list(SkillListParams)` and `delete(SkillDeleteParams)`, found on `client.skills()`.

```rust
// params: SkillCreateParams
client.skills().create(params).await // Skill
```